# Worked example: a signed-JWT credential for a Claude Tag Bundle

Suppose a partner service issues access tokens in exchange for a signed JWT, as RFC 7523 describes. With the `oauth2_jwt_bearer` auth type, Claude Tag gets that token and sends it on requests from sessions that use the Bundle. This body goes to the beta Claude API endpoint `POST /v1/organizations/claude_tag/bundles/{bundle_id}/credentials`:

```json
{
  "allowed_hosts": ["api.example.com"],
  "display_name": "Partner JWT",
  "auth": {
    "type": "oauth2_jwt_bearer",
    "audience": "https://auth.example.com",
    "issuer": "my-client",
    "private_key": "<unencrypted RSA private key, PEM format>",
    "token_endpoint": "https://auth.example.com/token",
    "jwt_lifetime_seconds": 600,
    "scope": "read"
  }
}
```

Four of these `auth` fields are required besides `type`. `audience` fills the JWT's `aud` claim and `issuer` fills `iss`. `private_key` is an RSA key in PEM format with no encryption, and `token_endpoint` is the HTTPS URL that trades the JWT for an access token.

The rest are optional. Here each JWT is valid for 600 seconds; the range is 1 to 3,600 and the default is 300. `scope` and `subject` set the `scope` and `sub` claims, and null for either one sends no such claim.

The response has `type: "bundle_credential"` and an `id` beginning with `apc_`. It also carries `bundle_id`, `display_name`, `allowed_hosts`, `path_prefixes`, `read_only`, `created_at`, `updated_at` and `last_used_at`. Its `auth` object repeats the audience, issuer, lifetime, scope, subject and token endpoint, and omits the private key, which is never returned.